**Anthropic's review and invoiced billing**

Anthropic's review is the step that normally sits between publishing a Linked billing app and that app going live. It doesn't take place when the publishing organization has invoiced billing, that is, when Anthropic invoices the organization for its API usage and the organization buys no prepaid credits. Such an app is live as soon as it's published. This behavior is part of Claude Platform OAuth, currently in beta.